Every lost-reasoning alert at an event-catering planner goes to the developer who owns chat history, and many turn out to have nothing to do with her code.

The alerts can be sorted by the `reason` in each `input_transformations` entry, which the Claude API returns under the `thinking-binding-controls-2026-08-01` beta header. Preserved thinking checks replayed `thinking` blocks, and three values tell the causes apart:

- `prefix_binding_mismatch`: the history that the app sent has changed since the block was produced.
- `model_binding_mismatch`: the conversation switched to a model that cannot read the block, which is not a bug in the app's code.
- `organization_binding_mismatch`: a Claude Fable 5.2, Claude Mythos 5.2, Opus 5.6, Sonnet 5.5+ or Claude Haiku 5.5 block was sent by another account.

Only the first points at history edits and belongs in her queue. Unrecognized values should be ignored, since later checks add more.